**Q: I'm new to this. My local MCP server reads an API key and a region from its environment, and it has to start in my project folder. How do I set that up when the MCP Inspector is the one launching it?**

Two launch flags cover this for a stdio server, which is a server that the MCP Inspector spawns as a process. Use `-e` to give the process an environment variable, repeating the flag once for each variable, and use `--cwd` to choose its working directory.

```bash
mcp-inspector -e API_KEY=abc123 -e REGION=us-east-1 --cwd ~/projects/my-server \
  node build/index.js
```

Here the Inspector runs `node build/index.js` in `~/projects/my-server`, with `API_KEY` set to `abc123` and `REGION` set to `us-east-1`.